`consulter-le-catalogue` is a skill included in M2Immo, a plugin in the Claude marketplace. It works in the M2Immoneuf catalogue, where it searches for, compares and checks new-build homes and land in France. Its described scope runs as far as putting the client in contact, which the French description words as "jusqu'à la mise en relation client".